**Automatic caching when the last entry is a one-turn note**

If a Claude Messages API request uses the top-level automatic caching field and ends with a one-turn system note, the breakpoint does not land on that note, since automatic caching skips it. Explicit breakpoints need the same care by hand: mark the last block of the preceding user turn, or the last `tool_result` block during tool use.

The reason lies in how turn-scoped system messages work (`clear_at: "next_user_message"`, in beta with header `mid-conversation-system-clear-at-2026-08-21`). After clearing, one is never part of a cache key, so a breakpoint there could not match, and `cache_control` on its blocks is rejected.